**Q: Before I add FullEnrich to Claude, can I check my understanding of the costs? I think I can preview searches for nothing and only spend credits once I want emails, phone numbers or an export.**

That is correct, with two additions. First, a FullEnrich account is required to use the plugin at all, even though search previews are free. Second, reverse email lookup also costs credits.

FullEnrich's Claude marketplace listing names three things that consume credits: enrichment, which adds work emails and phone numbers to selected contacts, reverse email lookup, and search exports. You can check your balance before any of these paid actions with the plugin's `get_credits` tool.